First-time setup of Claude Models on Google Cloud (Anthropic managed), the Anthropic-operated Claude API accessed via a Google Cloud project, consists of three parts:

1. A subscription through Google Cloud Marketplace.
2. Two services that have to be enabled.
3. An Anthropic organization.

The third item is required even though credentials, IAM access control and billing are all handled on the Google side.